Parallel tool results go back to the Claude API together. After Claude calls several independent tools in one response and the application runs them concurrently, every result belongs in a single user message. Order inside that message matters too: the tool results come first, and any text follows them. Returning results this way is one of the conditions for parallel tool use to cut latency, alongside executing the calls concurrently.